A new app integration, plus an app update that uses its client ID, is the only route back once an iOS or macOS app's App Attest access to the Claude API has been cut off in this way: existing tokens stop working, devices can't obtain fresh ones, and every bundle ID in the old integration is affected permanently. The action with these effects, intended for compromised or retired apps, is revoking the app integration.